Following a thread's live stream, opening a session resource and paging through past events need no separate grants on Claude Models on Google Cloud (Anthropic managed). A single IAM permission covers `GET /v1/sessions/{session_id}` along with GET requests to its `/events`, `/events/stream`, `/resources`, `/resources/{resource_id}`, `/threads`, `/threads/{thread_id}`, `/threads/{thread_id}/events` and `/threads/{thread_id}/stream` paths, nine routes in total. That permission is `sessions.get`. It is part of `roles/claude.viewer`, which means the Viewer role exposes each session's complete event history.